# Design note: rolling out Remote Control auto-connect across an organization

This note is for administrators who want developers' Claude Code terminal sessions to connect automatically to Remote Control, which makes a local session reachable from claude.ai/code or the Claude mobile app. On Team and Enterprise plans, an Owner must first enable the Remote Control toggle in Claude Code admin settings.

**Where to put `remoteControlAtStartup: true`**

| Location | Developer chose `off` |
|---|---|
| MDM policy or managed settings file that Claude Code applies | Auto-connect turns on anyway |
| Server-managed settings only (Claude Code v2.1.339 or later) | Auto-connect stays off |

With the server-managed route, Claude Code asks developers who have picked neither `on` nor `off` before it enables auto-connect.

**Developers on `default`.** Setting **Enable Remote Control for all sessions** in `/config` to `default` erases the personal choice. The admin default then applies if there is one, and Claude Code's own default applies if not. When the applicable default is on, the developer gets a prompt in a terminal session first.

**Repositories can opt out but not in.** A `false` in `.claude/settings.json` or `.claude/settings.local.json` disables auto-connect for that repository and beats a managed `true`. A `true` in those files is ignored.

**Machines with `DISABLE_TELEMETRY` or `DO_NOT_TRACK`.** With only one of these variables set, neither the admin default nor Claude Code's own default auto-connects sessions. After confirming that their Claude Code version meets the requirement for these variables, such developers turn the option on in `/config` themselves, provided the organization doesn't require Trusted Devices. Where Trusted Devices is required, Remote Control is unavailable until the variable is unset; if sessions still don't auto-connect after that, the developer turns the `/config` option on.